**Effort choices that Claude Code doesn't save**

Some effort level changes in Claude Code last only for the session in which they were made, and your saved default for the model stays as it was. In an interactive session on your machine, typing a level such as `high` after `/effort` saves it. Two other contexts don't: running `/effort` within a `-p` run, and picking a level from the effort control on a browser or phone that is connected through Remote Control.